A developer is asked to cut the cost of a small menu-translation service for restaurants. The usage report shows huge volumes on a Claude model that the service's code never calls.

That mismatch comes from the report's scope. The Usage and Cost Analytics API covers the whole organization, including Claude Code and Console use. An API key shared across projects also blends their traffic, so a per-project read becomes unattributable, including a later check that a cost change worked.

Before relying on the numbers, she checks that the measured footprint plausibly matches her code: the same models and a believable order of magnitude. Here it doesn't, so she reconciles the report against an estimate from the code and narrows the reads to her project. Her optimization effort follows the translation service's own spend, whatever the blended organization total suggests.